**Connection method in the All connectors row**

Besides permission levels, the All connectors row on a Claude Enterprise custom role's Connectors tab accepts a connection method. Choosing Individually (members sign in with their own accounts) or Managed authorization (beta; members connect automatically through the identity provider) in that row sets a baseline for every connector at once. Connectors added later receive the same baseline. Admins use it to define the role's default method and then override particular connectors that should connect the other way.